**Q: With Anthropic's reusable QA-check prompt, do I end up with a list in the chat that I copy around? And what does it catch?**

You get a skill. The sample prompt in Anthropic's Education Report "How people check Claude's work" tells Claude: "Deliver the check as a skill, not as text in the chat." The skill accepts a draft as pasted text, a file, or a doc link, runs every question in order, and quotes the exact lines in the draft that decide each question.

The check targets four kinds of problems: wrong facts or numbers, reasoning or claims you couldn't defend if challenged, context the reader needs that isn't on the page, and a tone that won't land with the audience. It works on any future draft, whether you, Claude, or both wrote it.